The claude-automation-recommender skill's plugins reference lists eleven official language server (LSP) plugins for Claude Code. They are typescript-lsp for TypeScript/JavaScript, pyright-lsp for Python, gopls-lsp for Go, rust-analyzer-lsp for Rust, clangd-lsp for C/C++, jdtls-lsp for Java, kotlin-lsp for Kotlin, swift-lsp for Swift, csharp-lsp for C#, php-lsp for PHP and lua-lsp for Lua.